**Q: My understanding is that an NDA with a non-solicit gets YELLOW in the commercial-legal triage even if the confidentiality terms all pass. Correct?**

Correct. The nda-review skill in Anthropic's claude-for-legal repository runs a scope check before reviewing NDA-specific provisions. A non-disclosure agreement (NDA) containing obligations beyond confidentiality is "auto-YELLOW regardless of the NDA-term analysis," YELLOW being the bucket that needs a lawyer's attention. Claude flags the non-NDA provisions with a note that names them and ends: "It's more than an NDA. Route for attorney review." The skill also tells Claude not to silently push a document labeled "NDA" through NDA triage when its substantive obligations amount to a services agreement, a term sheet or a covenant package.